A math homework helper has Claude reason through a problem before answering, then continues the conversation over many turns. The developer wants that reasoning reused cheaply and plans to put a reuse marker directly on it.

The reasoning arrives as thinking blocks, and prompt caching on the Claude API doesn't allow those to be cached directly with `cache_control`. They can still end up in the cache: when thinking blocks appear in previous assistant turns, they can be cached alongside the other content. He should therefore place the breakpoint on a later cacheable block, such as a text block, or use automatic caching with a top-level `cache_control` field, which targets the last cacheable block. His cost estimates need one adjustment. Thinking blocks cached this way count as input tokens when they are read from the cache.